Thinking blocks differ between Claude Haiku 5.5 and Claude Haiku 4.5 in retention and in content. On retention, Claude Haiku 5.5 keeps the blocks from earlier turns in context, where they add input tokens, while Claude Haiku 4.5 keeps only the latest turn's. Thinking block clearing is the feature for removing older ones. On content, a Claude Haiku 5.5 block in a Messages API response has an empty `thinking` field by default and carries only a `signature`; summarized text appears when the request sets `thinking: {"type": "adaptive", "display": "summarized"}`.